**Q: I keep seeing Collibra in the Claude marketplace. What is it actually for?**

Collibra is listed as a plugin in the Claude marketplace, under the tagline "Context and control for AI." The plugin is built around Collibra's MCP server, which the listing describes as connecting AI assistants to an organization's enterprise data intelligence platform. Through that connection, according to the listing, users can search data assets and business glossary terms, explore technical lineage, retrieve semantic context for tables and columns, manage data classifications, work with data contracts, and create or edit assets. The marketplace page shows an "Add to Claude" button and names 24 tools that the server provides.